Before sharing a skill with colleagues, a technical writer called Henrik wants to know whether his one-line summary is good enough for Claude to tell when the skill applies. That line is the `description` field in the frontmatter of `SKILL.md`, and it must say both what the skill does and when to use it.

He can check it against the three bad examples in Anthropic's "The Complete Guide to Building Skills for Claude":

```yaml
# Too vague
description: Helps with projects.

# Missing triggers
description: Creates sophisticated multi-page documentation systems.

# Too technical, no user triggers
description: Implements the Project entity model with hierarchical relationships.
```

The first says almost nothing about the work. The second names an output but gives no condition for use. The third is written in implementation terms and contains nothing a user would say. If Henrik's line resembles any of them, it needs specific tasks and trigger phrases.